**Spotting MCP and settings problems on a Claude Code runner**

Placing `mcpServers` in `settings.json` has no effect on a self-hosted runner, since it is ignored there. That mistake began to be reported on December 17, 2026, as did a broken `managed-mcp.json`, managed settings that are invalid, and a host MCP server that fails or requires sign-in. Claude Code 2.1.352 surfaced all four as warnings in the self-hosted runner's log.